**Claude Sonnet 5 and the browser toolset overhead**

Claude Sonnet 5 is the one supported model with its own overhead figure for the browser use tool. Declaring `browser_toolset_20260801` with default members adds about 6,670 input tokens to each Claude Sonnet 5 request. The other supported models, among them Claude Sonnet 5.5, Claude Opus 5 and Claude Haiku 5.5, take about 6,610. Both numbers are approximate and cover the member tool definitions plus the tool use system prompt.